Hannah builds a study companion for nursing students, and sessions often run through an entire evening of questions. Her app follows the standard approach for the Claude API: since the API doesn't remember earlier messages, it saves every message in a list and sends Claude the whole list with each new one. She asks a colleague whether resending everything is her only choice.

There is an alternative she can try. Message threads are a feature for apps on the Claude API that don't want to send the whole conversation every time. They are in beta, which Hannah should factor into her decision. If she stays with her saved list instead, its rules still apply: keep one list per conversation, send all of it with each message, and leave what's already in it unchanged.